Dana, an on-call administrator at a fintech company, has a terminal open and five minutes before a meeting. She wants a quick look at how Claude Code settings are being served across the organization, without writing a program.

One curl command to the Claude API's Get Claude Code Managed Settings Configuration endpoint does it:

```bash
curl https://api.anthropic.com/v1/organizations/claude_code/managed_settings/configuration \
    -H 'anthropic-version: 2026-10-21' \
    -H 'anthropic-beta: ce-claude-code-managed-settings-2026-10-06' \
    -H "Authorization: Bearer $ANTHROPIC_API_KEY"
```

The `ANTHROPIC_API_KEY` variable has to hold an organization-level Admin API key with the `read:claude_code_managed_settings` scope. The JSON reply shows the managed settings mode (`organization` or `rbac_groups`) and the precedence order of role-based access control (RBAC) Groups that have settings. Dropping the `anthropic-beta` line returns `404`, as does calling from an organization not enabled for the beta. The Claude Code Managed Settings API is in beta and available to Claude Enterprise organizations only.